The BioRender integration for Claude is open to all BioRender users who have an active account. To authenticate the connection, each user must log in with their BioRender credentials. After that, they can search BioRender's templates and their own files directly from Claude. One exception affects some workplaces, where an admin has to turn BioRender on before people can use the integration.